**Q: I'm starting a fresh cost dashboard for our Claude Enterprise org. A colleague said `user_cost_report` is the current recommended endpoint, so I should build on that, right?**

Your colleague's advice is out of date. `GET /v1/organizations/analytics/user_cost_report`, which reports per-user cost in USD, is one of the legacy Claude Enterprise usage and cost reports. For a new integration, build on the Usage and Cost Analytics API and call this endpoint instead:

```
GET /v1/organizations/analytics/cost
```

If your team already has code that calls `user_cost_report`, Anthropic's guide "Migrate from the Claude Enterprise usage and cost reports" covers moving it over. The legacy endpoint is limited to Claude Enterprise organizations and needs an API key with the `read:analytics` scope.